The last item on a cleanup checklist at a used-bookstore marketplace reads "delete the key the installer used." The developer has just finished maintenance on the VM that connects the listings server to Claude, and he cannot find any such key.

None exists. In MCP tunnels for Claude Platform (research preview), the setup component of a Docker Compose deployment with programmatic access authenticates through Workload Identity Federation. The host supplies an OIDC JWT in `ANTHROPIC_IDENTITY_TOKEN`, together with a federation rule ID and an organization ID, rather than an API token. After `docker compose run --rm setup` finishes, whether for the first install or a tunnel token rotation, there is no API token to revoke.

Workload Identity Federation tokens are short-lived, 1 hour by default, and expire automatically. The checklist item can be removed. A later rotation needs a newly minted `ANTHROPIC_IDENTITY_TOKEN`, since the earlier one will have expired.